CrowdStrike Falcon Foundry is a plugin listed in the Claude plugin marketplace on claude.com. It gives Claude a set of development skills for building cybersecurity applications on the CrowdStrike Falcon platform. The areas those skills cover are UI development, collections, functions, workflows, API integration, security patterns and debugging workflows.